The `/v2` segment in `github.com/anthropics/anthropic-cli/v2` exists because Go requires a module at major version 2 or later to end its path in that version. It applies to the `ant` CLI for the Claude API, whose version 2.0.0 is the first on API version `2026-10-21`. Anyone installing with `go install` adds the segment:

```bash
# Before
go install 'github.com/anthropics/anthropic-cli/cmd/ant@latest'

# After
go install 'github.com/anthropics/anthropic-cli/v2/cmd/ant@latest'
```

The earlier path still works, but it installs the latest v1 release and shows no error or warning.